A weekly export of Claude Enterprise activity might loop over `summaries` and tag each per-user usage or cost entry with `actor.email`. Neither field exists in Claude Enterprise Analytics API responses on API version `2026-10-21`, and the API won't return an error to say so. Since newer Anthropic SDK and `ant` CLI releases use that version by default, an upgrade alone can trigger the gap. The export should take activity summaries from `data` and the user's email from `actor.email_address`.